**Q: I'm new to this. Why would the Claude Code Migration Kit want the judge built before Step 1 rather than near the end?**

Because building it late caused trouble. According to RUN-NOTES.md, all three test runs built their judge inside Step 6, which is the late-judge failure that `prompts/00b-judge-setup.md` exists to prevent. In Run 1, a Python → TypeScript port, the parity referee that compared the port with the original shipped two comparator bugs and reported 12/12 false divergences before it could be trusted. The 00b prompt was reconstructed from the method stated in the kit's companion blog post plus that Run 1 lesson. It has not yet been exercised by any run.